A design document for a car-rental counter assistant lists three assumptions carried over from a prototype on the Claude API: the same rate limits, the same billing process and the same optional features. Procurement has since chosen Claude Platform on AWS for production, and the developer checks each line.

The first assumption holds. The rate limits documented for the Claude API, which cap how many requests an organization can make over a period of time, apply to Claude Platform on AWS as well.

The second does not: billing and limit management work differently on Claude Platform on AWS, which has its own rules for rate limits and quotas.

The third fails for one feature the prototype relied on. Fast mode is not available on Claude Platform on AWS, so the production design there has to work without it.